Cross-browser checks in Firefox or WebKit have nothing pre-installed to run on in the cloud sandboxes of Claude Managed Agents (beta), since neither browser is there. Chromium is included, but an agent can miss it by installing its own version of the automation library, which then searches for a browser build that the sandbox lacks. The way to avoid this is to skip the install and use the Playwright packages for Python or Node.js that come with the sandbox.